**What's the recommended way in Claude's Python SDK to get a typed object back instead of a JSON string?**

Call `client.messages.parse()` and pass a Pydantic model as `output_format`. This is the recommended method for JSON outputs, the structured outputs feature that sets the format of Claude's response.

```python
from pydantic import BaseModel
# ...


class ContactInfo(BaseModel):
    name: str
    email: str


client = Anthropic()

response = client.messages.parse(
    model="claude-opus-5-6",
    max_tokens=1024,
    messages=[
        {
            "role": "user",
            "content": "Extract the contact: John Smith (john@example.com)",
        }
    ],
    output_format=ContactInfo,
)

print(response.parsed_output)
```

The SDK handles four jobs here. It transforms the schema of `ContactInfo`, sends the result as `output_config.format`, validates the response, and returns the parsed model in `response.parsed_output`.